**Troubleshooting: the first Enterprise Frontier Safeguards request on Google Cloud**

This entry applies to platforms that serve end customers through Claude Models on Google Cloud (Google managed) with Enterprise Frontier Safeguards (EFS). EFS is in beta and writes retained prompts and responses to a Cloud Storage bucket in your project.

**What success looks like.** Your first request should be a test, sent ahead of real traffic. A new file should show up under `slab/` in the bucket within a few minutes:

```bash
gcloud storage ls --long --recursive gs://YOUR_BUCKET_US/slab/
```

**Symptom: `storage_bucket_required`.** Two things need checking. One is whether the bucket for the request's region is active. The other is whether EFS is turned on for the project. Walk back through enrollment in order:

- Anthropic side: in the Verification Portal, go to **Programs**, open **Enterprise Frontier Safeguards**, and confirm that the project that calls Claude is on under **Google Cloud projects**. If the project doesn't appear, ask your Anthropic account team.
- Google side: confirm that you asked the account team to have Google enroll the project, and that the team confirmed.
- After that confirmation: the `aiplatform.googleapis.com` service should be on, your models should be enabled in Model Garden, and 15 minutes should have passed before any request.

**Symptom: `storage_not_approved`.** This error points at the end customer's user profile, the record with an ID starting `uprof_` that accompanies each request. Verify that the request names a profile and that the profile is active. If you created it moments ago, allow time, because a new profile can take a minute or longer to arrive at Google Cloud.

After any fix, send the test again and look for the new file before opening real traffic.